**Sliding windows, keep-last-N and micro-compaction**

Sliding windows, keep-last-N and "micro-compaction" of old tool results all change messages that a Claude API client has already sent. So do client-side summaries, media caps and context-length recovery after an error. Under preserved thinking, on models such as Claude Fable 5.2 and Claude Haiku 5.5, a `thinking` block is valid only while every message before it matches what produced it, so any path that shortens, summarizes, reorders or rewrites history needs review. For summaries, note whether any turns are replayed verbatim afterwards, because that decides which fix recipe applies.